A sticky note on the monitor reads "check which account you're in!" It belongs to an engineer at a hotel group that runs a separate Anthropic organization for each brand's concierge agent, and it is the only thing stopping her from rolling out one brand's changes to another.

The Anthropic Terraform provider (beta) can do the checking. Setting `organization_id` in the provider block ties the configuration to a single organization:

```hcl
variable "organization_id" {
  type = string
}

provider "anthropic" {
  organization_id = var.organization_id
}
```

On every plan, the provider verifies that the current credentials belong to that organization. When they belong elsewhere, it refuses to proceed.

She can look up each brand's ID in two places: the Organization settings page of the Claude Console, or the output of `ant auth status`.